# Tone rules in the claude-cookbooks `review-issue` command

Anthropic's claude-cookbooks repository on GitHub holds code and guides for developers who build with Claude. Among its files is `.claude/commands/review-issue.md`, a command that takes an issue number and has Claude review that GitHub issue and draft a reply, which is posted only if the user approves it. A part of the file titled Response Tone Guidelines sets how those drafts should sound.

The baseline is a reply that is "professional, friendly, and concise". Claude is also told to thank contributors for their engagement.

Declining gets its own rule. When a proposal for new cookbook content is not a fit, the command asks Claude to be "direct but not dismissive". Another guideline calls for actionable next steps when possible, so a draft should give the contributor something to do next if there is such a step.

Two further guidelines govern length and manner. The first is to link to resources rather than explain everything inline. The second warns against over-explaining and against being overly apologetic.

Three templates follow the guidelines under the heading Example Responses:

- **Bug Report Response**, for a report of something broken.
- **Question Response**, for someone asking about usage or API behavior.
- **Proposal Decline Response**, for turning down suggested content.

Each template opens by greeting the issue's author as `@username`. The command sorts issues into six types (Spam/Noise, Bug Report, Cookbook Proposal, Question, Community Resource and Duplicate), and these three full templates cover bug reports, questions and proposals that are declined.